Duplicate workspaces keep appearing in the Claude Console for an agency that builds chatbots for local gyms. Its onboarding script retries any call that doesn't fully succeed, including the one that creates a workspace for each gym.

The retry is the cause whenever the Admin API create request returns `workspace_created_incomplete`, which can come up while setting up customer-owned storage for Enterprise Frontier Safeguards (beta). At that point the workspace already exists, so a second create produces a second workspace.

The script should stop retrying on that code and follow the response's message. Usually the message says to update the workspace identified in `error.details.workspace_id`. There is one exception: if the organization has Legacy Zero Data Retention (ZDR) and the message says to update the workspace, the right action is to archive that workspace and create a new one instead.